**`chat_metrics.distinct_connectors_used_count`**

`chat_metrics.distinct_connectors_used_count` gives the number of distinct claude.ai connectors a user used. It is returned by List User Activity (`GET /v1/organizations/analytics/users`), available on the Claude Enterprise plan with the `read:analytics` scope. Two kinds of calls are excluded: calls whose connector could not be identified, and all calls from organizations with zero data retention. The value is approximate (typical error under 2%) in date-range mode, which `starting_date` enables, and null on aggregated rows where a distinct count cannot be computed.